**Showing contracted rates instead of list price in Claude Code**

An organization that has negotiated per-model rates and a discount multiplier can have Claude Code report costs on that basis. The adjusted amounts show up in telemetry cost figures, in the status line and in `/cost`, where list price would otherwise be used. The feature shipped on August 25, 2026 in release 2.1.243 as a managed setting called `modelPricing`.